Schema validation passed, yet my tool wrote an incomplete file. Both fields were present and both were strings. What did I miss? (Claude API, streaming, `eager_input_streaming: true`.)

Probably the stop reason. With eager input streaming, tool input arrives unbuffered, and any stop other than `tool_use`, such as `max_tokens`, can cut a `tool_use` block off partway through its input. A truncated input usually parses as a valid partial object, so a shortened `contents` string can look acceptable. The check that catches this case is on `stop_reason`:

```python
message = stream.get_final_message()
if message.stop_reason == "tool_use":
    ...  # validate the input, then run the tool
```

Run tools only when `stop_reason == "tool_use"`. The presence of a `tool_use` block in the response is not sufficient, and schema validation is still required as well.